`disableClaudeAiConnectors` is a Boolean Claude Code setting that turns off the claude.ai MCP connectors Claude Code fetches itself. It may appear in any settings file: user, project, local or managed. The default is `false`, so your connectors are fetched. Servers that you pass explicitly with the `--mcp-config` flag are not affected by it.

```json
{
  "disableClaudeAiConnectors": true
}
```